The fictional worked incident in the On-Call Kit's deploy-rollout triage reference, from Anthropic, closes with a new starter alert on feed silence. The alert fires when the deploy feed has been quiet for more than 24 hours while deploys are still landing. Before it, no alert existed for feed silence. The stated purpose is that "the next regression is caught by a rule, not a bored human."